Autocomplete turns up nothing useful. A Go developer on a garden-design service wants to add the Anthropic tool that a product manager requested, and has been browsing the same family of types that supplied web search and web fetch for the existing `client.Messages.New` call.

The requested tool is the advisor tool, and it is in a different place. In the Anthropic Go SDK its struct is `BetaAdvisorTool20260301Param`, which lives in the beta namespace, the part of the SDK reached through `client.Beta`. The request that carries it is sent with `client.Beta.Messages.New`.

The name begins with `Beta` and otherwise follows the usual pattern for Anthropic-defined tools, with a version suffix (`20260301`) and the ending `Param`. For the garden-design service, adopting the advisor tool means making that request on `client.Beta.Messages.New` in place of `client.Messages.New`.